A logistics broker has Claude click through an old carrier portal that offers no API. The same automation, upgraded from Claude Fable 5 to Claude Fable 5.2, still runs on Amazon Bedrock but returns a 400 error on the Claude API.

The difference is the computer use tool declared in the request. Claude Fable 5 accepts a `tools` entry of type `computer_20251124` with its beta header. On Claude Fable 5.2, that entry returns a 400 error on every platform except Amazon Bedrock, which explains why one deployment kept working. Declare the `computer_toolset_20260801` toolset in place of `computer_20251124` for requests to `claude-fable-5-2`. Claude Mythos 5.2 has the same restriction outside Amazon Bedrock, where the fix is likewise to declare the toolset and update the agent loop for it.